How a company pays for the Claude API decides whether its customers can be billed for the Claude usage in its product. Prepaid credits and invoiced billing both qualify, since Anthropic is paid directly; a cloud marketplace arrangement does not. The feature with this condition is Linked billing, in beta. In a qualifying Claude organization, each step of setting up the app must also be performed by someone with the Admin role.